The first sign of trouble at a subtitle translation bureau is usually a translator's complaint. Last month the cause was an encryption key that had stopped working, and the on-call engineer found out late. They want Anthropic to call their server when something like that happens.

Organization webhooks do this. An organization webhook endpoint is a URL where Anthropic sends events about your organization, and a customer-managed encryption key that stops working is one such event. The engineer registers the URL through the Admin API under `/v1/organizations/webhooks` and chooses which event types it receives.

The feature is in beta on the Claude API, and its beta header is:

```
anthropic-beta: webhooks-2026-10-07
```

The organization must have organization webhooks turned on, or requests return a `404`. An organization that can use customer-managed encryption keys has them, unless it has HIPAA readiness enabled.